**Cross-directory lookup for `resume`**

Cross-directory lookup lets a Claude Agent SDK session be resumed by ID from any working directory, because Claude Code searches beyond the current project directory for that ID. It works on the same machine only: the session file still has to exist locally. Before Claude Code v2.1.223, the lookup was scoped to the current project directory and its git worktrees. SDK versions that bundle an older CLI keep that narrower behavior.